**I was told Anthropic's own tools, like memory, only show up on Google Cloud if Anthropic is managing the deployment. We're on the Google managed one. Are we out of luck?**

That isn't the case for the memory tool. Claude Models on Google Cloud comes in two forms, Anthropic managed and Google managed, and the Claude memory tool is Available on both. The support is identical: you use it through the Messages API, with all models.

Your Google managed setup can therefore let Claude keep a directory of memory files, saving what it learns during one conversation and reading it back in the next. You supply the handler, because the tool is client-side: Claude requests each file operation and your application executes it.